**Building your own Claude connector: local or remote**

Where a homemade tool runs decides both how it connects to Claude and which guide to read. For a remote connector, the connector building docs are the reference. For a tool that runs on the developer's own machine, the reference is the MCPB guide, and the result is a desktop extension, which can be used only in Claude Desktop and Claude Code.